A junior developer reading a recorded audit plan notices that the change actually made was not the first one on the to-do list, and she asks her mentor whether a step was skipped by mistake. The plan is `plan/PLAN.md` in `examples/support-desk/example-run/` of Anthropic's `anthropics/single-agent-loop-kit` repository, and the order was deliberate.

In the 2026-10-08 run, the audit's verdict for the `orders` and `shipping` subagents was a merge. The plan's worklist carries that out as one fold of the pair straight into the main agent. The plan's default order puts this ahead of the returns fold. The example's runbook, however, asks for returns first because it is the smallest change to watch. The run followed the runbook, so the returns fold was the one change made, and the `orders` and `shipping` item was not run.